A CI script that pushes checked-in agent definitions to Claude Managed Agents is an example of a hand-rolled sync loop that owns its agent. Such a loop can accept a rule in which the latest update wins: a concurrent change gets overwritten, and no error reaches either side. To get that behavior, call `agents.update()` (`POST /v1/agents/{id}`) without the optional `version` field, which otherwise checks the request against the agent's current version.